**Limits on Claude Code mods**

Hooks and mods API calls in a Claude Code mod, a plugin with a hooks module, run under time limits and size limits. Claude Code skips a hook that exceeds a time limit. For example, all `ui.key` hooks for one key press share 50 milliseconds, mods API calls included; that event requires v2.1.333 or later. The element tree returned by a `ui.render` hook has limits too. A tree over the nesting, element, `Raster` cell, or `Image` byte limit isn't drawn.